The head of a federal procurement team is building a case for giving his staff an AI agent. His director asks a pointed question: where would the agent get its information about the competitive landscape, and what would the staff gain?

He can point to Tango, a plugin in the Claude marketplace for searching US government contracting data. According to its listing, the Tango server gives AI agents access to "reliable, LLM-friendly federal procurement competitive intelligence." LLM stands for large language model, so the phrase describes information suited to use by such a model. The listing also states the purpose: procurement professionals can then "focus on delivering on mission." When he writes up his answer, he attributes both the reliability claim and the stated benefit to the Tango listing, since those are its own words about the product.